A first-time contributor has working code and three naming doubts: what to call a list of request interceptors, which words to use for a tool's parts, and how to name the function that builds a tool tied to a particular version. The style notes in the CLAUDE.md of anthropics/anthropic-sdk-typescript answer each.

The word "middleware" is never pluralized. A list of them is still `middleware`, as in the client's `middleware` option and `applyMiddleware`, and `middlewares` is never used.

Names use API terms. The notes give `tool`, `input_schema` and `run` as examples.

A factory, meaning a function that creates something, takes a date suffix when it builds a versioned tool. The example is `betaAgentToolset20260401`. With those notes, the contributor renames `middlewares` to `middleware` and adds the date to the factory's name.